Every hour, a job that data engineer Mei-Lin wrote fetches the same list of qualifying organizations from Anthropic by its ID and compares it with the last copy, in case something was edited. She has also sketched logic for merging partial updates onto an earlier copy.

Neither piece is needed for eligibility lists in the Claude API. An eligibility list holds the organizations that Anthropic has determined meet the definition in one of its policies, and each version of it has three properties: it is complete, it is one file, and it never changes. A version therefore stands alone, with nothing to merge, and rechecking it for edits finds nothing new.

Mei-Lin can read a version once through the beta endpoint `GET /v1/user_profiles/eligibility_lists/{eligibility_list_id}` and record its `elst_...` ID. The endpoint works only for platforms that Anthropic has approved for this.